The testimonial template in the SEC compliance checklist of Anthropic's Claude for Financial Advisors plugin (July 2026 snapshot) reads: "This testimonial was provided by a current client [/ non-client]. [No] compensation was provided. [Material conflicts: ...]" The third-party rating template reads: "[Rating] awarded [date] for [period] by [provider]. [Compensation [was/was not] paid to receive or promote the rating.]" Both belong to a disclosures library that firms adapt to their approved language.